**What is `parentSettingsBehavior` doing next to the gateway login keys?**

*I'm reviewing the managed settings file that points Claude Code at our Claude apps gateway. Two keys are obviously about login, and I assumed `parentSettingsBehavior: "merge"` also controls the login screen. Does it?*

No, that key concerns Claude Desktop. Setting it to `"merge"` lets Claude Desktop deliver the gateway's egress allowlist to the Claude Code sessions it launches. Opening `/login` on the **Cloud gateway** screen with the URL filled in is the job of the other two keys. All three go in the per-OS managed settings file that you deploy through MDM or directly on disk:

```json
{
  "forceLoginMethod": "gateway",
  "forceLoginGatewayUrl": "https://claude-gateway.internal.example.com",
  "parentSettingsBehavior": "merge"
}
```